The `xhigh` and `max` effort levels on Claude Sonnet 5.5 belong to work where you have measured a gain in quality. Both thinking and replies grow much longer at these levels. They also rule out one setting: `between_tools`, the thinking option that runs the model without up-front thinking, isn't accepted at `xhigh` or `max`, and a request that combines them returns a 400 error. Up-front thinking therefore can't be turned off at either level.